**Q: I thought context management in the Claude API had one global token threshold. Can old tool output get dropped at a different point than the summary kicks in?**

Yes, because the threshold belongs to each edit. Both the tool-result clearing edit (`clear_tool_uses_20250919`, which drops old tool results) and the compaction edit (`compact_20260112`, which summarizes the conversation) accept a `trigger` of the form `{"type": "input_tokens", "value": N}`. A Claude Cookbook demo from March 20, 2026 gave them different values in Python:

```python
context_management = {
    "edits": [
        {"type": "clear_tool_uses_20250919",
         "trigger": {"type": "input_tokens", "value": 200_000}},
        {"type": "compact_20260112",
         "trigger": {"type": "input_tokens", "value": 180_000}},
    ],
}
```

That request used the betas `context-management-2025-06-27` and `compact-2026-01-12`. The 200,000 and 180,000 figures were chosen for demonstration, and production values depend on how your agent's context grows.